Six of the seven APIs under Zoom's classic `workspace:read` scope also appear under `workspace:read:admin`, so the admin scope's list is not a complete superset in the scopes reference of the Zoom plugin for Claude (anthropics/knowledge-work-plugins). The single exception, shown for `workspace:read` and absent from the admin list, is the API for retrieving a floor map, named Get a workspace location floor map.